A new hire on a video-captioning team needs to open the Claude Console for the company's AWS-billed Claude account. She asks a colleague to create a login for her, and the colleague can't find where.

Nobody has to create one ahead of time. On Claude Platform on AWS, Claude Console access is federated through AWS IAM, meaning her AWS identity gets her in. She follows two steps:

1. Assume an IAM role that holds the `aws-external-anthropic:AssumeConsole` permission.
2. On the **Claude Platform on AWS** service page in the AWS Console, choose **Admin** or **Developer**, then click **Sign in**.

The AWS Console issues a JWT, a sign-in token, and sends her browser to `platform.claude.com`. The first time she does this, the platform provisions her Claude Console user just-in-time. What her colleague must arrange is an IAM role with that permission.